Video-viewing records, carrier data, DMV records and consent for SMS messages or calls can each bring a US federal sectoral regime into a privacy triage. Anthropic's claude-for-legal privacy-legal plugin has Claude check for them alongside financial, health, education and children's data, and research and cite the specific provision if one applies. In the order given, the plugin's use-case-triage skill names the matching regimes as VPPA, CPNI, DPPA and TCPA, offering them as examples of other federal overlays.